**Q: I'm putting together a cost spreadsheet for a Claude API support agent that reasons between tool calls. For input I've summed the prompt, the conversation and the tool results. Anything I've forgotten?**

Add a column for earlier thinking. A tool loop counts as one assistant turn no matter how many requests it needs, and the thinking Claude produced on earlier requests of that turn stays in the context and is billed as input. For request three, count the thinking from requests one and two. This applies on every model, so moving from Claude Opus 5.5 to Claude Sonnet 5.6 doesn't remove the column.

Don't assume equal amounts per step. The first request after user input typically holds most of the reasoning, and a request that only processes tool results can skip thinking at any effort level.